**Q: I'm new to the `ant` CLI. What do I type to start a session with memory and then talk to it?**

Anthropic's "Agents that remember" workshop for Claude Managed Agents uses two commands. First, `ant beta:sessions create` makes the session with a memory store attached, and `--format json | jq -r .id` captures its ID. Then `ant beta:sessions:events send` delivers a `user.message` event to that ID. `$AGENT`, `$ENV` and `$MEM` hold the agent, environment and memory store IDs.

```bash
MEM_RESOURCE='{"type":"memory_store","memory_store_id":"'"$MEM"'","prompt":"Track which CwC sessions I have attended, resource links I mention, and anything I flag to follow up on.","access":"read_write"}'

SES_D=$(ant beta:sessions create --agent "$AGENT" --environment-id "$ENV" \
  --title "Recall test (with memory)" \
  --resource "$MEM_RESOURCE" --format json | jq -r .id)

ant beta:sessions:events send --session-id "$SES_D" \
  --event '{"type":"user.message","content":[{"type":"text","text":"What features did they announce at the CMA talk? Give me the go link for my notes."}]}'
```